A contributor is building a page for a catering business and has a title, two paragraphs of explanation and a column of invoice amounts. She needs to know which typeface goes where. The artifact style guide of Anthropic's Small Business plugin (`small-business/shared/artifact-style.md`) assigns three roles, each a CSS custom property.

`--font-display` is for page titles and section headers only. It is set at weight 600 with `text-wrap: balance`, and it is never used for body copy. `--font-body` covers everything read as prose, so her two paragraphs use it. `--font-mono` is for every number that sits in a column: currency, counts, and dates in a table. The guide pairs that font with `font-variant-numeric: tabular-nums`. Her invoice amounts take the mono font with tabular figures, and so would a column of due dates beside them.